List Workspaces For Service Account is an endpoint of the Claude API, called as `GET /v1/organizations/service_accounts/{service_account_id}/workspaces`. It lists the workspaces that one service account is a member of. The path has a single parameter, `service_account_id`, a string holding the ID of the service account to look up. Calls need an OAuth access token with the `org:admin` scope, because Admin API keys are not accepted on this endpoint.

```
GET /v1/organizations/service_accounts/{service_account_id}/workspaces
```